Managed settings on a developer's computer are worth keeping alongside the Enterprise Admin Console in just one case: the organization needs something for Claude Code that the console can't set. The computer then has to be told to follow the console as well, which also makes it turn away other organizations. Adding the organization's ID to the managed settings does this, under the key `forceLoginOrgUUID`. Computers where developers need an Anthropic API key are the exception and use `allowedAdminConsoleOrgUUIDs`.